**Input tokens jumped on turn two of a Claude API chat with thinking**

*My second request has far more input tokens than the text I sent seems to justify. The earlier thinking block is only a short paragraph. What's being counted?*

That paragraph is a summary, and the Claude API doesn't measure the summary. A thinking block from an earlier turn that stays in the context is billed as input tokens at the length of the full thinking behind it. If Claude thought for 3,000 tokens, a kept block counts as 3,000 input tokens, however brief the visible text.

Whether a block stays depends on the model, since models differ in which earlier blocks they keep. Any thinking block that the API strips or drops isn't billed.